**Who can read session files on a Docker Compose host**

Membership in the Docker host's `docker` group gives read access to the files of self-hosted Claude Managed Agents sessions in a Docker Compose deployment. Private repositories that were cloned for a session are among the readable files. Stopping the stack doesn't clear them, because no volume is removed while the stack is stopped. The files last until the stack removes the volume that holds the session's `/workspace`.